**A 400 for an organization with no parent**

An organization that belongs to no parent organization can receive HTTP status 400 when it asks the Claude API for its RBAC Roles at `GET /v1/organizations/rbac_roles`. The reason is that the endpoint serves only organizations that have a parent organization. In the response body of this List RBAC Roles call, part of an API offered to Claude Enterprise organizations only, `error.details.error_code` is then set to `parent_organization_required`.